# Worked example: from download to a verified listener

An administrator is installing Claude Code's self-hosted Agent Proxy, a public beta feature, on a Linux VM at `10.0.4.10`. Runners will connect by IP address, so the listener certificate was made for that address. The VM has no egress proxy in front of it; with one, the egress proxy settings would have to be set before the download.

In her own terminal on the VM, she downloads the proxy as the `agent-proxy` account, spelling out the full path to its `claude` and to the key file:

```bash
sudo -u agent-proxy -H /var/lib/agent-proxy/.local/bin/claude self-hosted-agent-proxy download --key-file /etc/agent-proxy/agent-proxy-key
```

The command names no version. This Claude Code installation pins one, and that version downloads after the license and beta notices print. She then enables and starts the `agent-proxy` unit.

Next comes the listener, the port where runners connect. She copies `serving-ca.crt`, the serving certificate authority's certificate, to a machine in the runners' network. The certificate has to verify against that file alone. Because the target is an IP address, `-verify_ip` takes the place of `-verify_hostname`:

```bash
timeout 10 openssl s_client -connect 10.0.4.10:8443 -CAfile serving-ca.crt -verify_ip 10.0.4.10 -verify_return_error -brief </dev/null
```

The output includes `Verification: OK`.

The opposite test runs from a machine that shares the proxy's private network but lies outside the runners' address range:

```bash
curl --noproxy '*' -sS --connect-timeout 5 https://10.0.4.10:8443
```

It ends with curl error `(28)`, and `(7)` would have been just as acceptable. Had curl reported the certificate error `(60)`, the connection would have gotten through, and the listener would be reachable from outside the range. She repeats the command with the VM's IPv6 address in brackets and looks for the same failure.